**Q: My manager thinks hiring human reviewers is the budget option for moderating posts, and training our own classifier is the next cheapest. Where does Claude fit on cost and timeline?**

The ranking is off. Traditional machine learning (ML) methods, such as training your own classifier, require significant engineering resources, ML expertise and infrastructure spending. Human moderation systems cost even more than that, so reviewers are the pricier of your manager's two options.

Using Claude, a large language model, for content moderation lets you get a sophisticated moderation system operational in significantly less time and at a much lower cost. Wanting a cost-effective, rapid implementation is one of the main indicators for choosing Claude over a traditional ML or rules-based approach to moderating user-generated content.